A ferry operator's booking agent runs on the Claude API, and its two developers disagree about how to make it quicker. One wants shorter prompts, the other a different model, and neither has a method for proving which change helps or what it costs in answer quality.

The Claude Cookbook has a runnable notebook, "latency optimization on the Claude API," that demonstrates such a method from start to finish:

1. It builds a latency eval, a test that measures response time, for a sample agent.
2. It applies one technique at a time.
3. It checks that output quality stays above a threshold.

Changing one thing per step lets the pair see what each idea does on its own. They can run the notebook at https://platform.claude.com/cookbook/latency-optimization-latency-optimization and then repeat the workflow on the booking agent, once its prompt already works well without constraints.